**Pre-launch checklist: access to the Compliance API Activity Feed**

Work through these items before handing an Activity Feed integration to the team that will run it. The Activity Feed is the Compliance API endpoint that lists activity across an organization.

☐ **The key is one of the two accepted types.** Compliance Access Keys start with `sk-ant-api01-`, and Admin API keys start with `sk-ant-admin01-`. Either can call the feed.

☐ **That key carries `read:compliance_activities`.** The scope is required on whichever key sends the request.

☐ **A minimal call succeeds.** One activity is enough for a smoke test:

```bash
curl --fail-with-body -sS \
  "https://api.anthropic.com/v1/compliance/activities?limit=1" \
  -H "x-api-key: $ANTHROPIC_COMPLIANCE_ACCESS_KEY" \
  -H "anthropic-version: 2026-10-21"
```

☐ **The platform has been checked.** On Claude Models on Google Cloud (Anthropic managed) and on Claude Platform on AWS, a request uses that platform's base URL and credentials in place of a key.

☐ **Sign-in reporting uses a restricted key.** To read one organization's sign-ins and sign-outs, call the feed with a key restricted to that organization. Adding `organization_ids[]` to a request is not a substitute, because a request with that filter leaves out activities that belong to an account.

☐ **The enablement date is written down.** Recording begins the first time the Compliance API is enabled for the organization, and nothing earlier is backfilled. Readers of the data should know where the history starts.

☐ **Access Transparency enrollment is noted.** For an enrolled organization, Access Transparency events are recorded even while the Compliance API is off. A few entries dated before the enablement date can therefore appear in the feed.